On a model such as Claude Opus 5, a Python computer use request went through `client.beta.messages.create` with `betas=["computer-use-2025-11-24"]` and a `computer_20251124` tool that had a name, a width and a height. Claude Opus 5.6 on the Claude API needs less. The beta header goes away, the call becomes `client.messages.create`, and neither a `name` nor a display size is sent. What remains is one entry for the required toolset, `computer_toolset_20260801`:

```python
tools=[{"type": "computer_toolset_20260801"}]
```